**Template for an agent's `description:` field**

The `description:` template in the plugin-dev plugin's agent triggering guide (part of its agent-development skill) gives Claude Code agent authors a fixed shape for the frontmatter text that the harness uses to decide dispatch. It opens with the conditions of use, lists typical triggers, and closes by pointing to the agent body:

```
description: Use this agent when [conditions]. Typical triggers include [scenario 1 phrased as a prose noun phrase], [scenario 2], and [scenario 3]. See "When to invoke" in the agent body for worked scenarios.
```